**Calling the Claude Desktop Admin API from a machine with an old curl**

A machine running a curl release before 7.76 can still call the Admin API endpoint for the Claude Desktop configuration, at the cost of losing the error message when a request fails:

```bash
curl -sS --fail https://api.anthropic.com/v1/organizations/desktop_config \
  -H "x-api-key: $ANTHROPIC_ADMIN_KEY" \
  -H "anthropic-version: 2023-06-01"
```

Here the key comes from the environment variable `ANTHROPIC_ADMIN_KEY`, and `--fail` is the fallback flag. With curl 7.76 or newer, the flag to use is `--fail-with-body`, which keeps the message.